A zoo's signage tool asked Claude for one plaque paragraph per animal in a bulk run. The requests succeeded, but the C# developer expected each reply to be a single string and found a list of wrapped pieces.

In the Anthropic C# SDK, a succeeded Message Batches result holds a message whose `Content` is a series of content blocks. Reaching the words takes three moves. `.Select(b => b.Value)` unwraps each block, `.OfType<TextBlock>()` keeps the blocks that are text, and `.Text` reads the string. The first two come from `System.Linq`, so the file needs `using System.Linq;`.

```csharp
if (item.Result.TryPickSucceeded(out var ok))
{
    foreach (var text in ok.Message.Content.Select(b => b.Value).OfType<TextBlock>())
    {
        Console.WriteLine($"{item.CustomID}: {text.Text}");
    }
}
```

This code sits inside the `await foreach` loop over `client.Messages.Batches.ResultsStreaming(batch.ID)`, which supplies `item`. Printing `item.CustomID`, the request's label, shows which animal the paragraph belongs to.